**First week on the Claude API. My translation app reuses the same instructions, term list and sample translations on every call. What's the least setup that gets them cached?**

Move that static material to the beginning of the prompt and set one `cache_control` marker where it ends. Tool definitions, system instructions, context and examples all belong up front, with the text to translate coming after.

```json
"system": [
  { "type": "text", "text": "<instructions and term list>" },
  {
    "type": "text",
    "text": "<sample translations>",
    "cache_control": { "type": "ephemeral" }
  }
]
```

A single breakpoint can stand alone, because automatic prefix checking finds the longest prefix that a prior request already wrote to the cache. The prefix also has to reach the minimum cacheable length for your model, such as 512 tokens on Claude Opus 5.6.